`CustomToolUseID` on a streamed `BetaManagedAgentsUserCustomToolResultEvent` identifies a custom tool call that already has a result in a Claude Managed Agents (beta) session. The server's result may reach your C# client earlier than the call it belongs to. So save the ID in a set, drop it from the approved calls that are waiting to run, and skip the call if it turns up later.

```csharp
Dictionary<string, BetaManagedAgentsAgentCustomToolUseEvent> approved = [];
HashSet<string> closed = [];

// In the stream loop:
if (e.Value is BetaManagedAgentsUserCustomToolResultEvent result)
{
    approved.Remove(result.CustomToolUseID);
    closed.Add(result.CustomToolUseID);
}
```